One type, `*anthropic.Error`, stands for all non-2xx Claude API responses in the Go SDK. A 400, a 429 and a 500 are therefore indistinguishable by type alone. There are no per-status classes to match, such as Python's `NotFoundError` or `RateLimitError`. Go code unwraps the error with `errors.As` and inspects `StatusCode` to learn which failure occurred.

```go
var apierr *anthropic.Error
if errors.As(err, &apierr) && apierr.StatusCode == 429 {
    // back off and retry
}
```